**Filling in the rest of the access rule**

An engineer on a crossword-hint app knows which EKS pod to trust. Still unanswered: which Anthropic identity the pod acts as, in which workspace, with what scope and for how long.

Those answers belong in the federation rule of Workload Identity Federation (WIF), alongside the `match` block that selects tokens:

```json
{
  "name": "prod-inference",
  "issuer_id": "fdis_...",
  "match": {
    "subject_prefix": "system:serviceaccount:inference:inference-worker",
    "audience": "https://api.anthropic.com"
  },
  "target": { "type": "service_account", "service_account_id": "svac_..." },
  "workspace_id": "wrkspc_...",
  "oauth_scope": "workspace:developer",
  "token_lifetime_seconds": 3600
}
```

`name` labels the rule, and `issuer_id` (an `fdis_...` value) points to the federation issuer registered for the cluster. `target` names the Anthropic service account by its `svac_...` ID. `workspace_id` takes a `wrkspc_...` ID. The example sets `oauth_scope` to `"workspace:developer"` and `token_lifetime_seconds` to 3600. The values are the same whether entered in the Claude Console's **Connect workload** wizard or sent to the Admin API.